The `/claim-chart` skill in Anthropic's claude-for-legal `litigation-legal` plugin treats a claim chart or element chart as a specialized tabular review. Its underlying pattern comes from the `corporate-legal:tabular-review` skill: citations are attached at the level of each cell, and each cell carries a verification state. The claim chart applies that pattern to the elements of a patent claim or of a civil cause of action or defense.